**The Zoom Phone widget shows up on my page just fine, but my code never receives a single event from it. What am I missing?**

If that widget is the Smart Embed iframe, the Zoom Phone preflight runbook describes this exact symptom. The runbook sits in the partner-built Zoom plugin in Anthropic's knowledge-work-plugins repository, and its fast decision tree reads: "Smart Embed iframe visible but no events -> missing init sequence or bad origin filtering." That gives you two places to look. Check whether your code runs the initialization sequence, and check whether your origin filtering is correct. Removing the filter is not the fix, because the runbook's security step requires Smart Embed `postMessage` handling to enforce a trusted origin.